“Couldn’t verify access” during linking has two cloud-specific checks beyond the causes that Claude Platform's Verification Portal lists, to be used when none of the listed ones fits:

* **AWS:** find out from your AWS admins whether a resource control policy keeps principals outside your AWS organization from assuming roles.
* **Microsoft Azure:** if Anthropic's app received the Reader role by some other route, for example through the Azure portal, delete that role assignment. A subscription owner then reruns the second of the Verification Portal's two commands.